**Worked example: extending a Zoom chat app with the Zoom plugin's team-chat guidance**

Consider a developer who has built a Zoom app on the Team Chat API and is working with the partner-built Zoom plugin for Claude, published in the anthropics/knowledge-work-plugins repository. The app was first configured with a single scope, meaning a single named permission that users grant when they authorize it: `chat_message:write`. Several colleagues have already authorized the app.

1. **Picking a second scope.** The developer consults the scopes reference in the plugin's team-chat skill. It lists `chat_message:write` and `chat_channel:read` as common Team Chat API scopes, and the developer decides to add the second.

2. **Adding it in Marketplace.** The developer updates the app in Marketplace so that it now includes `chat_channel:read`.

3. **Planning for reauthorization.** Here the reference's pitfall applies. It warns that once scopes have been added in Marketplace, users frequently have to reauthorize to grant them. The colleagues authorized the app before the new scope was added, so the developer asks them to authorize again. If the new scope appears not to be granted, a missing reauthorization is worth checking.

4. **Considering a bot.** Later the team wants to use Zoom's Chatbot API. The same reference gives different guidance for it: the Chatbot feature relies on bot credentials, and setup typically involves turning the feature on and then using the bot token. The developer therefore plans that work around the bot token.